**If I never call `/v1/skills`, do my Skill requests keep ZDR status?**

*My theory: only the upload endpoint stores anything, so a plain Messages request that uses a pre-built Skill like xlsx should still count as zero data retention.*

That theory doesn't hold. Agent Skills, the packages of instructions and resources that Claude loads when relevant, are not eligible for zero data retention (ZDR), and the status applies to two kinds of traffic: requests to `/v1/skills`, and requests to `/v1/messages` that use `skills`. A Messages request that uses a Skill falls in the second group whether or not you uploaded anything yourself. Skill definitions and execution data are retained according to Anthropic's standard data retention policy.